**Do I have to resend the whole conversation for the code execution sandbox to keep my files? I'm on the Python SDK.**

No. With the Claude API's code execution tool, files live in a container (the sandbox where code runs), and the container's ID is what brings them back. Read `response1.container.id` from the first response, pass it as `container` on the next call, and include the tool both times. The second `messages` list can hold only the new user message.

```python
client = anthropic.Anthropic()
tools = [{"type": "code_execution_20250825", "name": "code_execution"}]

response1 = client.messages.create(
    model="claude-opus-5-6",
    max_tokens=4096,
    messages=[{"role": "user", "content": "Save a random number to '/tmp/number.txt'"}],
    tools=tools,
)

response2 = client.messages.create(
    container=response1.container.id,
    model="claude-opus-5-6",
    max_tokens=4096,
    messages=[{"role": "user", "content": "Square the number in '/tmp/number.txt'"}],
    tools=tools,
)
```

Containers expire 30 days after creation. An expired one can't be reused, so resend without `container` to get a new one.